A message box that no longer offers "Chat" and "Cowork" options signals that the account has the new Claude experience, in which chat and Claude Cowork are merged. No mode needs to be selected before starting work, since a task can be described in any conversation. Team and Enterprise users see this only where "Chat and Cowork unified" is turned on, while Pro, Max, and Ultra plans have it available without that condition.